A quote is due this afternoon, and the part model is still awaiting approval. The senior estimator trusts the model and asks whether hours calculated from it can count as more than a rough guess.

Rung 3 of the four-rung hours ladder in the `quote-build` skill of Anthropic's Claude for Manufacturing plugin covers geometry-derived hours, produced by either of two routes, the CAM path or the feature path. Two conditions apply:

- The geometry estimate's `approval.status` is `confirmed`, or it is `draft` with the estimator's explicit say-so in the current run, recorded.
- The `cutting_data_basis` is `plant_library` or `estimator_entered`.

Her draft model can therefore qualify if she gives that say-so and the cutting data meets the second condition. Anything on `fusion_default` cutting data does not qualify, and neither does anything from an unconfirmed model without the say-so.